Internal apps at an architecture studio all sit in subfolders of one site, such as `http://tools.example.com/wiki`. Following that habit, a developer plans `http://tools.example.com/agents` as the link in warning emails about the studio's drawing-review agents.

That address breaks two rules of `console.url`, the setting on a self-hosted Claude Managed Agents server that holds the address where people open the server's console. Risk detection alerts, which report high-risk sessions and paused agents, link to it. First, the value must have no path, which rules out `/agents`. Second, it must use `https`. Plain `http` works only for a loopback address or `localhost`, and `tools.example.com` is neither.

A hostname of its own, served over `https`, satisfies both rules:

```yaml
console:
  url: https://cma.example.com
```

On Docker Compose and Kubernetes, this goes in the settings file, inside the existing `console` section if there is one. The environment variable name is `CMA_CONSOLE__URL`.